**A vendor told me our Compliance API connection could stop a Claude prompt before it's processed. True?**

That claim describes a different feature. The Compliance API is a retrieval tool: your organization calls it after the fact to collect activity, chats, files, projects, session transcripts, and users for audit and export. It reports on requests that have already happened.

Real-time blocking in a Claude Enterprise organization belongs to Inference hooks. Anthropic sends each governed request's transcript to an AI security server that you or your security vendor operates, and a request that receives `deny` never reaches the model. The user sees a blocked-by-policy message containing your server's `deny_reason`. Voice mode is an exception: the call usually ends with a general error, and the reason isn't shown.